**Claude apps gateway: a compromised host is out of scope**

The Claude apps gateway threat model excludes a compromised gateway host, because the host is your infrastructure to secure. It has the upstream credential and distributes managed settings to every connected developer. Control over the gateway's configuration is therefore comparable to control over your MDM (mobile device management) system. The Claude Code CLI shows an approval dialog for shell-capable settings, which limits silent changes but doesn't replace host security.